**Which Python SDK version brought each kind of response control**

Parsing a response into a custom type became possible in Anthropic's Python client on 2024-01-30, with release 0.13.0. Streaming a raw response was older by twelve days, having arrived on 2024-01-18 in release 0.10.0. Simply reaching the raw response object, the underlying HTTP response, came first, on 2023-11-08 in release 0.6.0. All three were client features of anthropic-sdk-python, the Anthropic Python SDK.